A product manager started several agent conversations in the Console last week. Today she opens her team's spreadsheet chat app, finds the conversation list empty, and fears they were lost.

An empty list is the intended behavior here. The sidebar of the assistant-ui × Claude Managed Agents quickstart (anthropics/claude-quickstarts) shows only sessions carrying this tag:

```
metadata.quickstart="assistant-ui"
```

Sessions made by another quickstart or in the Console don't have the tag, so `ownedSession()` filters them. That function in `lib/owned-session.ts` guards every session-touching route, since the server's Anthropic credentials can see every session in the workspace, including those of other agents. Her Console sessions can exist and still be absent from this sidebar.